An identity provider application that handles terminal logins for a self-hosted Claude Managed Agents server needs extending before it supports the browser console. Make both changes. Allow the server's origin, such as `https://cma.example.com`, to make cross-origin requests, which is the CORS setting. Also register the server's HTTPS address, ending in a slash as in `https://cma.example.com/`, as the application's second redirect URI.